**Running Test permissions for the Microsoft 365 connector**

**Test permissions** checks whether the tools in Claude's Microsoft 365 connector have the Microsoft permissions they need, on Team and Enterprise plans. To reach it, go to **Organization settings > Connectors**, open the menu in the **Microsoft 365** row, and select **See details**. Where tabs appear, open **Tools** or **Configuration**. Select **Test permissions**, and if a Microsoft sign-in window opens, sign in with a work or school account. The result **All permissions approved** means the listed tools have what they require.